Claude Cowork turns a conversation with Claude into a working session. The session divides the roles in a simple way. The person describes the task, Claude makes a plan and executes it, and the person steers along the way while the work is under way. During the session Claude acts directly on the person's files, folders, and apps.